**Layout of a `save_plan_to_file` document**

`save_plan_to_file`, the Python helper that stores Claude Agent SDK plan-mode plans in the Claude Cookbook chief of staff notebook (September 2025), opens each Markdown file with a title and four metadata lines: Created, Prompt, Model and Plan Source. The plan text follows, and the file closes with "This plan was generated in plan mode and has not been executed."

```python
f.write(f"# {title}\n\n")
f.write(f"**Created:** {datetime.now().strftime('%Y-%m-%d %H:%M:%S')}\n")
f.write(f"**Prompt:** {prompt_summary}\n")
f.write(f"**Model:** {model_name}\n")
f.write(f"**Plan Source:** {plan_source}\n\n")
```